**What to check before a proxy key is issued for a pod**

Which cluster context will receive the key, which namespace, and which Secret name? Can `kubectl` actually reach that namespace? An operator answers these four questions first, and only afterward issues the key for the self-hosted Agent Proxy, the Claude Code component that runners register through by default once they have its address. The checks apply to a proxy deployed as a Kubernetes pod, where the key arrives through a Secret mounted into the container.